**`run_conversation_loop` for a second session with memory (Python)**

`run_conversation_loop` is the function that drives each session in the Claude Cookbook tutorial "Memory & context management with Claude Sonnet 4.6" (May 22, 2025). To start a new session that reuses Claude's memory tool, the Python code builds a new `messages` list containing only the new user request. It then passes the memory handler, `memory`, again through the `memory_handler` argument. Here `code_to_review` holds the text of the file being reviewed.

```python
messages = [
    {"role": "user", "content": f"Review this API client code:\n\n```python\n{code_to_review}\n```"}
]

response = run_conversation_loop(
    client=client,
    model=MODEL,
    messages=messages,
    memory_handler=memory,
    system="You are a code reviewer.",
    max_tokens=2048,
    max_turns=5,
    verbose=True,
)
```